**Briefing: Zingage and its reported results with Claude**

Zingage is a North American healthcare startup whose AI agent platform was built specifically for home-based care. It automates the operational back office for agencies working under private pay, Medicaid, hospice, and skilled nursing models. Anthropic's customer case study on the company says that Claude, used through the Claude Platform, powers Zingage's reasoning layer, and that Zingage automates care coordination for 400+ home care agencies.

The case study reports the following outcomes. Several come from a single agency, as noted.

- **Cost.** One Enterprise Medicaid agency cut after-hours labor costs by 82% and maintained shift coverage at 98%. Zingage replaced that agency's $300K-per-year on-call rotation at a fraction of the cost.
- **Revenue.** A private pay agency, a Senior Helpers franchise, grew biweekly revenue by 35%, from $96K to $130K, within six months of deployment. The stated reason is that answering every client inquiry immediately, including after hours, captured business that used to go to voicemail or to a competitor.
- **Speed.** Average issue resolution fell to under 5 minutes, compared with 20–30 minutes of manual coordination. For a call-out, meaning a caregiver reporting that they cannot work a shift, the case study cites under 40 minutes to a confirmed replacement.
- **Capacity.** One agency went from 4,000 to 8,000 managed care hours per week with the same team size.
- **Automation.** The rate reached 97%+ on targeted workflows once Zingage was fully deployed.